A browser-based directory tries to fetch the public description of Noor's remote MCP server and hits a cross-origin error. Noor begins collecting a list of permitted origins, then realizes she cannot predict which sites will want to read the file.

For an MCP Server Card she does not need that list. A card is a metadata document describing a remote Model Context Protocol server, and SEP-2127 (created 2026-01-21, now Final) states that wide-open CORS is acceptable for it. Noor can serve the card with this header:

```
Access-Control-Allow-Origin: *
```

The reason is that cards carry only public, read-only metadata. That reasoning depends on the card staying clean: servers MUST NOT put credentials, internal network topology, proprietary logic, or user/session-specific data in it. The normative CORS requirements are maintained in the `modelcontextprotocol/experimental-ext-server-card` repository.